**Briefing for Site Owners: Audits, Projects and Account Limits in Ubersuggest for Claude**

**The plugin.** Ubersuggest appears in the Claude marketplace at claude.com/marketplace/plugins/ubersuggest-by-neil-patel. Powered by Ubersuggest, it covers keyword research, competitor analysis, backlinks, site audits and AI search visibility. This briefing deals with site audits, projects and rank tracking, and the terms of access.

**Site audits.** A crawl is an automated pass through a site's pages. With the plugin, a site owner can run a crawl, follow its progress and then obtain the list of technical issues along with the URLs that they affect. PageSpeed performance audits are also offered.

**Projects and rank tracking.** Rank tracking means following where a site places in search results for chosen keywords. Users can create projects, add keywords and competitors to track, check ranking positions over time and review suggested SEO (search engine optimization) opportunities. The related tools include `create_project`, `get_project`, `add_project_keywords` and `add_project_competitors`.

**Access.** The first step is to connect an Ubersuggest account. How much data a user can reach depends on that user's Ubersuggest plan, since data access follows the plan's limits.

**What the connector does not do.** The plugin can create projects and add to them, but its listing states that the connector never deletes projects. The listing likewise says that it never publishes anything on the user's behalf.